**Q: "Picking the Right Model" workshop: skill name and file layout?**

The Claude Code skill for this Code with Claude workshop is `eval-audit-and-sweep`. It is laid out like this:

```
.claude/skills/eval-audit-and-sweep/
├── SKILL.md
└── references/
    ├── audit.md
    ├── sweep.md
    └── tau2-bench.md
```

`SKILL.md` is the entrypoint and routes Claude to one of the workshop's two phases, audit or sweep. Inside `references/`, `audit.md` is the Phase 1 eval health checklist, and `sweep.md` covers the Phase 2 grid, instrumentation and plotting. The third file, `tau2-bench.md`, holds sweep specifics for Sierra's tau2-bench benchmark. The files are in Anthropic's anthropics/cwc-workshops repository, under `rightmodel/`.